**Shell commands for Claude across cloud platforms**

Teams reaching Claude through AWS, Google Cloud or Microsoft can let it request shell commands just as teams on the Claude API can. On the AWS side, support is stable on Amazon Bedrock, including bedrock-runtime, and on Claude Platform on AWS. For Claude Models on Google Cloud, both the Anthropic managed and the Google managed offerings have stable support. Microsoft Foundry and the Claude API itself are stable as well. The feature in question is the bash tool, a client tool currently at version `bash_20250124`.